**Q: Weird one. After paging through an MCP server's resource list, my client shows one resource twice, and another that I know exists is missing. Doesn't the protocol guarantee that the pages line up?**

It doesn't. The Model Context Protocol (MCP) specification, version 2026-07-28, gives no cross-page consistency guarantee for paginated list results. If the underlying data changes between page fetches, a client may observe duplicates or gaps, which is what you're describing.

The `ttlMs` value doesn't protect you either. It is a freshness hint telling the client how long it can reasonably avoid re-fetching, and servers MAY change the data before it expires. Each page is also cached independently with its own clock. A client that requires a consistent snapshot SHOULD re-fetch the list from the beginning, without a cursor.